A QA engineer has been told that the company's meeting recorder gets no picture. Before she files a long bug report, she wants a few lines that she can drop in to see whether frames can arrive at all.

The Zoom plugin's troubleshooting guide for the Zoom Meeting SDK on Windows offers a quick test for missing raw video, to be run after successfully joining the meeting. It has two parts. First, the code gets an `IMeetingRecordingController*` from `meetingService->GetMeetingRecordingController()` and calls `StartRawRecording()` on it. Second, it gets an `IZoomSDKVideoSource*` from `rawDataHelper->GetRawdataVideoSourceHelper()` and calls `subscribe(userId, Raw_Video_On)`.

```cpp
// After successfully joining meeting
IMeetingRecordingController* recordingCtrl = meetingService->GetMeetingRecordingController();
recordingCtrl->StartRawRecording();

IZoomSDKVideoSource* videoSource = rawDataHelper->GetRawdataVideoSourceHelper();
videoSource->subscribe(userId, Raw_Video_On);
```

She then watches whether the callback `onRawDataFrameReceived()`, which had never fired, begins to fire.